**One data migration, four timings: where a new async result goes**

A migration runs as an async tool call on the Claude API. Claude's latest response was unusable (empty, or cut off by `max_tokens` partway through a tool call), so the application left it out of `messages`. The previous `user` message is last again and receives the migration's next result. What happens depends on what that message already says about the migration.

**It says nothing about the migration.** Perhaps it only answers a `wait` call. The new result, running or final, is added. The wait answer remains, since it says how that wait ended, and so do all other blocks.

**It holds the first running result, and the migration has ended.** The first running result is the block that first marked the call as running. The final result replaces it outright, keeping the job ID or other identifier. The API would accept one block containing both texts, but leftover wording that the work is still running can lead Claude to call `wait` and not report the outcome.

**It holds the first running result, and the migration is only halfway.** Output doesn't belong in a first running result, so the block stays untouched. The new output waits for the final result. To deliver it earlier, the application resends the request and sends the output as a late result after Claude's response.

**It holds a progress update.** This is a late result with `"status": "running"` that carried interim output, such as "300 rows copied so far". It is replaced by one block that has the output of both results and the `status` of the new one; otherwise the update's output is lost. The words "so far" can remain even beside a final outcome, because the API tells Claude a late result's `status`.